**I've added a fair number of plugins before and like to know what each skill is for. In MegaScenes' Song Generator plugin, when does `vocal-accompaniment-megascenes` apply, and what do I get back?**

The `vocal-accompaniment-megascenes` skill is meant for one situation: a person wants to mix their own voice recording with accompaniment audio and adjust levels. Its description reads "Use when the person wants to mix their own voice recording with accompaniment audio and adjust levels: create the finished file with MegaScenes and give them its file link." So the skill directs Claude to produce the finished file through MegaScenes and then hand you the link to that file. Both audio inputs come from you, since Song Generator does not create speech or music from a prompt.